**Reading a trip-planner log through `thinking_turns`**

A trip-planning agent written in Python calls `claude-opus-5-6` on the Claude API. Its conversations carry `thinking` blocks (Claude's reasoning) from earlier turns, so it uses thinking block clearing to manage context size and prompt caching. The strategy is part of the context editing beta and needs `betas=["context-management-2025-06-27"]`. The agent sends:

```python
context_management = {
    "edits": [
        {
            "type": "clear_thinking_20251015",
            "keep": {"type": "thinking_turns", "value": 3},
        }
    ]
}
```

That setting retains thinking from the last 3 assistant turns, with the turn in progress as one of them. Here is a session log:

| # | Message | Turn |
| --- | --- | --- |
| 1 | User asks for trains to Lyon | starts A |
| 2 | Assistant thinks and calls a tool | A |
| 3 | User message with only `tool_result` blocks | still A |
| 4 | Assistant thinks and lists options | A |
| 5 | User says "thanks" | starts B |
| 6 | Assistant replies with no thinking block | B |
| 7 | User asks about hotels | starts C |

The request ends at row 7. Turn C is in progress and takes the first slot. Turn B takes the second even though it has no thinking to preserve, because turns without thinking blocks are counted too. Turn A takes the third, so the thinking in rows 2 and 4 survives.

Row 3 did not open a turn, since a user message made up solely of `tool_result` blocks extends the current one. Every other kind of user message begins a new turn.

Lower the value to 2 and the slots go to C and B, so A loses its thinking. At 1, because the request finishes on a message that starts a new turn, thinking is removed from all earlier assistant turns.